To shut off a credential that leaked from an MCP tunnel in Claude Enterprise, an Owner matches the exposed string against the partial **Token** values shown on the tunnel's page. Depending on the type, the match sits under **Connect tokens** or **Setup tokens**. Be aware that for a connect token, each host or cluster relying on it drops its connection until a replacement arrives. The Owner then opens the token's three-dot menu and selects **Revoke**.